Nobody knows yet where a vintage-car restoration advisor will finally be hosted, but its developer must choose a model this week. Restorations span long chats, so the app will have old turns summarized while keeping Claude's latest reasoning.

That design uses compaction and preserved thinking (beta, header `compact-2026-09-04`), in which the API writes the summary and thinking blocks in kept turns can stay valid. Only three models are listed for it on every platform: Claude Opus 5.5, Claude Sonnet 5.5 and Claude Haiku 5.5. Any of them leaves open the Claude API, Claude Models on Google Cloud (Google managed), both Microsoft Foundry hosting options, Amazon Bedrock and Claude Platform on AWS. Every other listed model is missing somewhere.

One limit applies to Claude Sonnet 5.5 and Claude Haiku 5.5: the `block_binding` setting, which controls how mismatched thinking is handled, works only with `thinking: {"type": "adaptive"}`.